**Short prompts, long stories, unexpected throttling**

A bedtime-story app sends the Claude API tiny prompts such as "a hedgehog who learns to sail" and receives tales several pages long. Its home-made throttle counts calls and keeps them well under the allowed number per minute, yet HTTP 429 (`rate_limit_error`) shows up every evening.

The throttle watches one meter out of three. The Claude API limits requests per minute (RPM), input tokens per minute (ITPM) and output tokens per minute (OTPM), and exceeding any single one brings a 429. For an app that writes far more than it reads, OTPM is the first to examine.

The response headers help confirm it: `anthropic-ratelimit-*-limit` gives the limits and `anthropic-ratelimit-*-remaining` the quota left, while `retry-after` gives the seconds to wait. A 429 without `retry-after` can point to another cause, the monthly spend cap, where retries fail until access resumes.